To show a progress bar for its Claude event sync, a pet-sitting marketplace's developer plans to strip the prefix from the saved bookmark, decode the remainder, and compare old and new values to estimate how much is left.

That bookmark is a cursor from the Compliance API Activity Feed, and cursor values are opaque strings that must not be parsed. The supported handling has two steps: persist the cursor from one response, then pass it on the next request. For reading newer activities, the client pages until `has_more` is `false`, saves `first_id` from the final response, and sends it unchanged as `before_id` on the next run:

```bash
curl --fail-with-body -sS -G \
  "https://api.anthropic.com/v1/compliance/activities" \
  -H "x-api-key: $ANTHROPIC_COMPLIANCE_ACCESS_KEY" \
  -H "anthropic-version: 2026-10-21" \
  --data-urlencode "limit=5000" \
  --data-urlencode "before_id=$SAVED_CURSOR"
```

The progress display can instead count stored activities and report completion when `has_more` turns `false`.